**Isn't `expected` just the gold answer?** That's what it meant in every test suite I've written, so I'm filling it with ideal responses for my Claude app's eval.

In an eval it's a ground-truth answer only some of the time. Most cases carry an `expected` field next to the input, and the grading method decides what it holds:

- **Programmatic check** (exact match, a label from a fixed set): the literal target.
- **Pairwise comparison** (a judge picks the better of two outputs): the baseline response to compare against.
- **Pointwise rubric** (a judge scores one output): possibly the per-case rubric text that the judge reads.

Choose the grader first, then shape `expected` to fit it. Don't let the field's contents dictate the grader.